Choosing a resolution for the screen images sent to a computer-operating agent involves weighing performance against cost, and 1080p struck a good balance of the two in Anthropic's internal testing. Other resolutions work too, up to a ceiling of 2576px / 3.75MP. These figures apply to computer use with Claude Opus 4.8, where 1080p is a tested middle ground and not the upper limit.